Lucía is the only engineer at a logistics startup with hires in several countries. She has to make the company's own system talk to Remote, and she doesn't yet know which address to call, what permission it needs or what it returns.

In the Remote.com plugin for Claude, `remote-api-integration` is the skill for building integrations that call the Remote.com REST API, whose developer site is developer.remote.com. That API covers global HR, payroll and EOR (employer of record). The skill is used when finding the right endpoint or scope, when reading an endpoint's contract, and when calling REST endpoints. Those three uses line up with Lucía's order of work in Claude Code: locate the endpoint and its scope, read the contract, then make the call.